**Returning a code review prompt from an MCP server**

A server that offers a code review prompt can answer with one user message, placing the line "Please review this Python code:" and the function under review in a content block of type `text`. It adds `"resultType": "complete"`, since Model Context Protocol (MCP) version 2026-07-28 requires servers to include `resultType`, and may add a description. The finished object is a `GetPromptResult`, the result of `prompts/get`.

```json
{
  "resultType": "complete",
  "description": "Code review prompt",
  "messages": [
    {
      "role": "user",
      "content": {
        "type": "text",
        "text": "Please review this Python code:\ndef hello():\n    print('world')"
      }
    }
  ]
}
```